To follow which users are spotlighted in a session, an app built on the Zoom Video SDK for Web listens for changes to the spotlight list. The handler gets an object whose `spotlightList` field is an array of entries shaped like `{ userId: number }`. The event to register for with `client.on` is `video-spotlight-change`.

```typescript
client.on('video-spotlight-change', (payload: {
  spotlightList: { userId: number }[];
}) => {});
```